**Q: Done probing with the Zoom Probe SDK. How do I shut it down?**

Use the tear-down and cleanup calls, which are the fifth and last step of the lifecycle in the probe-sdk skill of the Zoom plugin for Claude (partner-built, in the anthropics/knowledge-work-plugins repository). The skill lists them in this order:

- `stopToDiagnose()` or `stopToDiagnoseVideo(stream?)`
- `releaseMediaStream(stream)`
- `cleanup()`

The question mark in `stopToDiagnoseVideo(stream?)` marks the stream argument as optional. By contrast, `releaseMediaStream` is shown with a plain `stream` argument, and `stopToDiagnose` and `cleanup` are shown with no arguments. This step follows comprehensive diagnostics, where the app streams live stats and waits for the final report payload.